**We don't host on GitHub, and I'd heard Claude Code marketplace plugins have to be on GitHub or in the marketplace folder. Are we stuck?**

You have other options. A plugin entry's `source` in `marketplace.json` tells Claude Code where to fetch the plugin, and relative paths, `github` and `git-subdir` are just the types most marketplace owners use. Four more exist:

- `url` fetches a git repository by URL, on any host.
- `archive` downloads a zip file over HTTPS.
- `npm` uses an npm package.
- `command` takes a directory produced by running a command on the machine where the plugin is installed.

For a plugin repository on another git host, `url` fits. If the plugin is a subdirectory of that repository, `git-subdir` also accepts a git URL.